**Does the Claude API task budget go down by the size of my request body?**

No. A task budget is a beta Claude API feature (header `task-budgets-2026-03-13`) that gives Claude an advisory token allowance for a whole agentic loop, and you set it as `task_budget` inside `output_config`. The thing it measures is what Claude sees: its thinking, its tool calls, the tool results that come back, and text. The number of tokens your client puts on the wire in a given request is a different quantity, and the countdown does not follow it. The two figures can drift apart in a tool loop, so a payload-size meter in your own code is not a reading of the budget that Claude is pacing itself against.